**The first question after a hive inspection**

A beekeeping advisor sends Claude a long apiary manual with every message. Most turns are cheap, but the first one after a keeper returns from the hives costs more than the plain input price, and the developer suspects a billing error.

This is how prompt caching on the Claude API is priced. The cache stores the prefix, the unchanged opening part of a request, so later turns pay a low read price. Storing it costs extra: 1.25x the input price for the default 5-minute duration, and 2x for the 1-hour duration. Those two write multipliers are the same on every current Claude model.

When a request misses the cache, under either duration, the whole prefix is billed at the write price instead of the read price. A keeper who stays away past the cache's lifetime therefore triggers a complete re-write of manual and history.